**Is polling the only way to learn that an MCP task changed state, or can the server tell me?**

A server can tell you, if it chooses to. The MCP Tasks Extension (SEP-2663, created 2026-04-27) says servers MAY push status updates as `notifications/tasks` notifications, on top of answering client polls to `tasks/get`. The params combine the ordinary notification params with the `Task` shape, as these TypeScript types show:

```typescript
export type TaskStatusNotificationParams = NotificationParams & Task;

export interface TaskStatusNotification extends JSONRPCNotification {
  method: "notifications/tasks";
  params: TaskStatusNotificationParams;
}
```

Pushing is optional for servers and supplements polling, so a given server might not offer it. Clients start listening by sending `subscriptions/listen` with the task IDs they care about.